The invention-intake skill in the ip-legal plugin of Anthropic's claude-for-legal repository is built for practices that handle patents. It instructs Claude to check the practice profile, the CLAUDE.md file describing the user's IP practice, before reading a disclosure. If the profile shows a trademark-only or copyright-only practice, with no patent practice, Claude is told to say that this skill is the wrong tool and to route the user elsewhere instead of screening the invention.